**Q: I'm curious about having one agent hand pieces of work to other agents. Does the Agent SDK Workshop cover that, or is it all single-agent stuff?**

It covers delegation in stage 2 of the guided demo. You turn on `ENABLE_SUBAGENTS` in `config.py` and re-run `./workshop demo`, and the agent can then delegate to specialists, which are called sub-agents. The features of the Claude Agent SDK for Python behind this stage are `AgentDefinition` and the `Task` tool. Stage 2 follows stage 1, where `ENABLE_TOOLS` lets the agent look things up, and it precedes stage 3, which adds memory. The task stays the same in every stage, so you can see what delegation changes. No code writing is required to try it.